**Q: Am I right that the live dashboards in Claude for Manufacturing actually get published somewhere and updated, unlike the plugin's other pages?**

Yes. The plugin has two live dashboards, Operations and the Quality Register, and they are the one exception to its rule that deliverables are produced in the conversation for the user to place. Both are published to the user's own Claude artifact store and updated in place, following the rules in `live-dashboard.md`. The artifact style guide is clear about what that store is not: it is not Microsoft 365, and it is not a system of record. Being published does not change how the dashboards look, because every rule in `shared/artifact-style.md` applies to them unchanged.